A recruiter at a logistics company keeps hitting the same three obstacles. She needs to know which people would suit an operations opening, how to reach them at an address or number that actually works, and which of them might consider leaving their current job. She already uses Claude and wonders whether an add-on covers this kind of work.

Lusha Talent Sourcing is a plugin listed in the Claude marketplace on claude.com, and its description lines up with her three questions. The listing reads: "Find best-fit talent, get verified contact details, and see who may be open to a move." Those are the listing's own claims, and the last one is hedged: it speaks of who "may be" open, not who certainly is. She can find the plugin at claude.com/marketplace/plugins/lusha-talent-sourcing, where the page offers an "Add to Claude" link.